# The `thinking` parameter

`thinking` is the optional Claude API parameter that configures Claude's thinking, and the beta `POST /v1/messages/count_tokens` endpoint accepts it. With the type `adaptive`, Claude decides when and how much to think. With the type `enabled`, known as manual extended thinking, the developer sets a `budget_tokens` of at least 1,024. Thinking tokens count toward the `max_tokens` limit. Which `type` values are accepted, and what happens when `thinking` is omitted, depend on the model.

```json
{"thinking": {"type": "adaptive"}}
```

```json
{"thinking": {"type": "enabled", "budget_tokens": 1024}}
```